`data/connect-token` is the file where a Docker Compose install of a Claude Enterprise MCP tunnel stores its connect token. When correcting a tunnel domain or ID calls for a new token, run this from the deployment directory:

```bash
(
  sudo -v && printf 'Connect token: ' && read -rs TOKEN; echo
  [ -n "$TOKEN" ] && printf %s "$TOKEN" |
    sudo install -m 0400 -o 65532 -g 65532 /dev/stdin data/connect-token &&
    sudo ls -l data/connect-token
)
```

The listing at the end should show the current time and a size above zero.